Claude Tag opens draft pull requests for bugs reported in a team channel, and those pull requests need a human check before anyone merges them. The check has two parts. The reviewer reads the changed code in the pull request, and confirms that the new test covers the case described in the bug report. An engineer makes the decision to merge.